An on-call developer for a construction group's asset-retirement tool sees the same project delete fail overnight, with backoff, dozens of times. Each response from Claude's Compliance API is a 403 `permission_error` whose `error.details.error_code` is `organization_compliance_restricted`.

The retries should stop. This code means that one of the organizations the key reaches has compliance settings that do not allow this kind of project, one in the new projects experience, to be deleted through the Compliance API. The project delete's message adds that the request cannot tell whether the project exists and that nothing was deleted. If the content has to go, the route is the company's Anthropic representative.

The developer also avoids marking the project as still present. This response can come after an earlier call already deleted the project, so whether it is gone needs a separate check.